**I tried turning a disabled key back on and got `org_api_key_limit_exceeded`. I'm not creating a new key, so why would a limit matter?**

The limit concerns active keys, and enabling a key makes its `status` `active`. The Claude API's Enable API Key endpoint, `POST /v1/organizations/api_keys/{api_key_id}/enable`, responds with HTTP status 400 and the code `org_api_key_limit_exceeded` when the organization has reached its limit of active API keys. The code appears as the value of `error.details.error_code` in the response body.

Check the prefix carefully. This one starts with `org_` and refers to the organization. A similar code, `workspace_api_key_limit_exceeded`, also comes with status 400 but means that the workspace is the one at its limit.